**Execution time and requests that include files**

Execution time, the billing measure for the Claude API code execution tool, can accrue without any tool call. When a request includes files, they are preloaded onto the sandbox container, so the time is billed whether or not Claude calls the tool. This concerns requests billed by execution time, which are those lacking `web_search_20260209`, `web_fetch_20260209` or a later version of either web tool.